To catch stalled jobs, a catering company's developer wrote a watchdog that skips anything marked as working and inspects only the stopped ones. A menu-costing job still sat for hours with an unanswered question.

The watchdog assumes that a busy session needs nothing, and that does not always hold in Claude Managed Agents (beta). In a session with async tools, or one with workflow runs open, a tool call can wait for your answer while the session's status stays `running`.

Two changes follow. First, answer each tool call when its event arrives instead of waiting for the session to go idle. Second, if the session uses async tools, extend the scheduled check so that it covers `running` sessions as well as idle ones, looking for calls that wait for your answer.